**Q: Is deep research across hundreds of papers a sensible job for Claude Managed Agents dynamic workflows? And how would I keep spend at, say, five dollars?**

It is a good fit. Dynamic workflows (beta), programs the agent writes to run many agents in the background, suit work with many pieces, parallel work, and long tasks that should complete sooner. Deep research is a typical example, along with audits, migrations and cross-checking.

The cost comes from the fact that each agent in a run consumes tokens. Set a session budget, which caps the whole session's spend with its workflow runs included. Mind the unit: the budget amount is in cents, so a five-dollar cap is written "500".